# One picker entry and no 1M label in Claude Desktop on 3P

You may see just one entry for a model in the picker of Claude Desktop on third-party (3P), with no **1M context window** label beside it, even though the entry's `name` matches the ID that your LLM gateway reports. Before treating this as a fault, check the configuration. A matching model is shown once and unlabeled whenever `prefer1m` or `modelPrefer1mContext` is set.